To keep a nightly agent on approved instructions, a solar-panel monitoring team copies its procedures folder into a frozen second repository after each sign-off. Claude Managed Agents (beta) offers a simpler control. Procedures under a repository's root `.claude/skills` directory load as repository skills, and those skills follow the checked-out state of the mounted repository.

The `github_repository` resource has a `checkout` field (`Checkout` in the C# and Go SDKs). When it names a branch or commit, the session discovers skills as they exist there. When the resource doesn't set it, they come from the repository's default branch. Setting `checkout` to the signed-off commit gives the nightly session exactly those procedures while edits continue on the default branch. The scan runs once at session start, in cloud sandboxes only, and the platform applies no review step of its own to what it loads.